**Q: Surely the main reason people don't verify Claude's answers is that they're rushed?**

Anthropic's researchers expected time pressure to lead, and it didn't. In the Education Report "How people check Claude's work," 62 of the 129 Claude Academy participants named a barrier to discernment (judging whether Claude's output is accurate and relevant), and lack of subject matter expertise topped the list.

AI lets people take on work outside their direct area of expertise, and it is hard to judge an answer without knowing what good looks like. Some non-technical participants described Claude leading them through software-development solutions where they couldn't tell good code or architecture decisions from bad ones. One learner watched online gardening videos to gain just enough knowledge to evaluate Claude's recommendations. The finding describes this group, mostly long-term daily users.